# Reference card: the self-hosted work poller in Python, TypeScript and Go

Claude Managed Agents environments of type `self_hosted` receive work through a queue that your side long-polls. The mid-level work poller claims items from that queue and hands them to your code without executing any tools.

## Constructing it

**Python** yields `work` items from a method under `client.beta`:

```python
client.beta.environments.work.poller(
    environment_id=..., environment_key=...,
    drain=..., block_ms=..., reclaim_older_than_ms=..., auto_stop=...,
)
```

**TypeScript** uses a class exported by `@anthropic-ai/sdk/helpers/beta/environments`:

```typescript
new WorkPoller({ client, environmentId, environmentKey, autoStop })
```

**Go** calls `environments.NewWorkPoller(ctx, client, environments.WorkPollerOptions{...})`, where the options struct carries `EnvironmentID`, `EnvironmentKey`, `BlockMs`, `ReclaimOlderThanMs`, `Drain` and `AutoStop`, for example `AutoStop: param.NewOpt(false)`. Three methods drive the loop: `poller.Next()`, `poller.Current()` and `poller.Err()`.

## What the options do

| Python name | Go field | Effect |
|---|---|---|
| `block_ms` | `BlockMs` | Takes a value from 1 to 999. `None` makes the poll non-blocking. |
| `reclaim_older_than_ms` | `ReclaimOlderThanMs` | Claims again any item that was leased to a worker that has died. |
| `drain` | `Drain` | Ends the iteration as soon as the queue has nothing left. |
| `auto_stop` | `AutoStop` | Posts a stop signal once the iterator exits. |

## Points to watch

- A `block_ms` of 0 or 1000 lies outside the accepted range. Non-blocking behavior is requested with `None`, which Go spells `param.Null[int64]()`.
- `drain` and `auto_stop` are separate settings. The first governs when the poller quits, and the second governs whether a stop signal is posted afterward.
- Turn `auto_stop` off (`False` in Python) when the container you launch for an item is responsible for the stop call.